A caterer drafting a menu with an AI wants to swap one dessert, and he does not want the whole menu rewritten to change a single line. He also likes to fix quantities himself, and he is often unsure what to tackle once the menu is settled.

Cove, a visual AI workspace built on Claude models, addresses each of these points. Both the user and the AI can edit all content in the workspace, which lets them build off each other's ideas. Cove's AI can make precise edits without re-streaming a whole answer, meaning it can change the part in question without writing out the full response again. At every step Cove also suggests many possible next steps, which its case study on claude.com says keeps users from getting stuck.